# Pipeline Sketch: Three Stages of an eDiscovery Pull, with Their Pitfalls

A typical eDiscovery flow on the Claude Compliance API has three stages. Each has one detail that is easy to get wrong.

**Stage 1: list users of one or more organizations.** Call `GET /v1/compliance/organizations/{org_uuid}/users` with a Compliance Access Key that has `read:compliance_user_data`. The pitfall is stopping early. A response ending like this has more to give:

```json
{
  "has_more": true,
  "next_page": "page_8aW5kZXgicG9zaXRpb25fdG9rZW5fOTE0"
}
```

Send that token, unmodified, as the `page` query parameter, and repeat until `has_more` is `false` and `next_page` is `null`. The `before_id` and `after_id` cursors belong to the Activity Feed and play no part here.

**Stage 2: filter against your own external records.** This happens in your code. Keep each matching record's `id`, such as `user_01WxYzAbCdEfGhJkMnPqRsTu`, because the next stage filters on `user_...` identifiers.

**Stage 3: feed the IDs into chat and project queries.** The parameter name depends on the target:

- Chats and messages take `user_ids[]`.
- The remote session list takes `user_ids[]`.
- The Activity Feed takes `actor_ids[]`.

All three can also be narrowed with `organization_ids[]`, which accepts a bare `uuid` or an `org_`-prefixed ID.

Local sessions are the exception. Their list offers neither a user filter nor an organization filter, so the match is made after retrieval from `user.id` on each session object. In Python:

```python
def sessions_for(local_sessions, wanted_ids):
    return [s for s in local_sessions if s["user"]["id"] in wanted_ids]
```